`CLAUDE_CODE_ENABLE_TELEMETRY` and the `OTEL_*` (OpenTelemetry) variables control telemetry export from sessions in Claude Desktop's Code tab. Administrators set them in the `env` block of their Claude Code managed settings. Placement needs care, because local, cloud and SSH sessions each read managed settings from different places. The admin console's OpenTelemetry form for Cowork does not replace these variables, as it applies to Cowork sessions only.